People spending their time on "the creative, strategic, high-judgment work that drives the business" is the goal that Arnab Bose, Asana's Chief Product Officer, set out. He described it as "Not AI that replaces people, but AI that works alongside them as a true teammate." The planned route includes stronger handling of multi-step and multi-app workflows, learning from how teams work, more enterprise application integrations and further use of Agent Skills. These are Bose's plans for the future of Asana AI Teammates.